**Telling the two AWS routes to Claude apart**

A model ID with the `anthropic.` prefix, as in `anthropic.claude-opus-5-5`, goes with the path `/anthropic/v1/messages` and the name `bedrock-mantle` as host and SigV4 (AWS request signing) service. That combination is Amazon Bedrock. The unprefixed ID `claude-opus-5-5`, the shorter path `/v1/messages` and the name `aws-external-anthropic` belong to Claude Platform on AWS. Both URLs reach the beta Create a Message endpoint of the Messages API:

```
https://bedrock-mantle.$AWS_REGION.api.aws/anthropic/v1/messages
https://aws-external-anthropic.$AWS_REGION.api.aws/v1/messages
```